Months after setting up Claude Code, a team lead named Ibrahim notices two patterns. Reviewers keep leaving the same comment on Claude's changes, and each time someone fixes it with a quick correction in chat. Also, whenever he runs the team's `/deploy` skill, he adjusts a few steps by hand. The team already has a CLAUDE.md and skills, so he assumed the setup was finished.

The triggers for adding Claude Code extensions also signal when existing ones need updating. A repeated mistake or a recurring review comment calls for an edit to CLAUDE.md, the persistent context loaded in every conversation, rather than another one-off correction in chat. A workflow that keeps getting tweaked by hand is a skill due for another revision. Ibrahim therefore writes the reviewers' point into CLAUDE.md and folds his manual adjustments into the skill's markdown file.